**Q: Last week I texted one of the helplines Claude suggested, and it helped a lot. Tonight is rough again. Did I use up my turn, or am I allowed to go back?**

You can reach out again. It's okay to contact a crisis helpline multiple times. Some services do have guidelines around how frequently people get in touch, so feel free to ask about their approach once you're connected.

Keep in mind that crisis helplines give immediate support and aren't ongoing therapy. If rough nights keep coming, a responder can point you toward longer-term help such as community resources, support groups, or mental health services. When Claude's crisis banner isn't showing, you can still find a helpline at claude.findahelpline.com.